**Decision guide: choosing a Claude model for a research agent**

This guide uses Anthropic's DeepResearch Bench II results on the Messages API with adaptive thinking. The figures cover the 44 tasks that every tested setting answered and the judge fully graded. Effort levels appear in code font.

| Model and effort | Score | Cost per task |
| --- | --- | --- |
| Claude Sonnet 5.5, `high` | 57.2% | $1.13 |
| Claude Opus 5.5, `medium` | 59.6% | $1.68 |
| Claude Fable 5.2, `high` (run before release) | 57.7% | $4.86 |
| Claude Fable 5.1, `high` | 62.5% | $6.10 |

**If cost per task matters most,** start from Claude Sonnet 5.5 at `high`. It was the cheapest setting measured.

**If a modest quality gain is worth paying for,** test Claude Opus 5.5 at `medium`. It beat Sonnet 5.5 by 2.4 points (95% interval 1.0 to 3.8) at about 1.5 times the cost.

**If the highest score is the goal,** Claude Fable 5.1 at `high` led the field. Its margin was 2.8 points over Opus 5.5 and 5.2 points over Sonnet 5.5, computed task by task before rounding.

**If you are considering Claude Fable 5.2 at `high`,** these results give little support for it on this kind of work. It cost 4.3 times as much as Sonnet 5.5 for a 0.5-point edge whose interval, -1.2 to 2.2, spans zero. Against Opus 5.5 it cost 2.9 times as much and scored 1.9 points lower (interval -3.6 to -0.2). Follow-up runs with the same tool setup put that deficit at 0.9 points, with an interval that includes zero.